**Q: A teammate told me to "set up a routine" in Claude Code. What is that? I only see scheduled tasks mentioned.**

Your teammate is using the earlier name. Routines are now called cloud scheduled tasks, and the name "routines" still appears, for example in the address claude.ai/code/routines.

A cloud scheduled task is a saved Claude Code configuration with three parts: a prompt, one or more repositories, and a set of connectors that link Claude to services such as Slack or an issue tracker. You package those once, and the task runs automatically from then on. Cloud scheduled tasks in Claude Code are in research preview, so their behavior, limits, and API surface may change.